**The `iss` + `agent_id` pair**

`iss` plus `agent_id` is the identity of the agent in a workload authorization grant, the JWT that a self-hosted Claude Managed Agents deployment trades for an access token. The authorization server accepts the pair only if it names an agent that the deployment's operator listed for that server. Two shortcuts are ruled out: `sub`, because its value can change, and any claim that agents share, because it doesn't single out one agent.